# Code review notes: Safety Cases client for Claude Models on Google Cloud

*Change under review: a service that calls the beta Safety Cases API, part of the Compliance API, on Claude Models on Google Cloud (Anthropic managed). It lists the Safety Cases that Anthropic sends the organization.*

**URL construction.** The change appends the path to a base URL that includes the workspace. This API uses the base URL without the workspace. Append the API path to that one, for example `/v1/compliance/review/cases`.

**Credentials.** The draft was adapted from a sample that sends Claude API credentials to `https://api.anthropic.com`. Both parts must change here: authenticate with Google Cloud credentials, and send requests to the Google Cloud base URL described above.

**Permissions.** The change hands `roles/claude.admin` to the whole team. That role does include the IAM permissions for Safety Cases, so the calls would be permitted. Those permissions cover every workspace, though, so please limit them to the callers that need them.

**Headers.** One request helper omits `anthropic-version`. Send it on every request, on this platform as on the others.

**Setup notes.** Add a first step saying that the Compliance API has to be turned on. Also mention that the Safety Cases API comes under Enterprise Frontier Safeguards, which is in beta and available under the organization's agreement with Anthropic.

**Health check.** The check fails when the list is empty. Any 200 from the list call means the caller can list cases, so treat it as passing.